Retrieval for contextual consistency is a technique that grounds Claude's responses in a fixed information set. Claude is given a defined body of content, such as knowledge base entries, to draw its answers from. The technique suits tasks that require consistent context, with chatbots and knowledge bases as typical cases. An IT support assistant supplied with entries on password resets and VPN connection is one illustration.